**I finally got my Drive cleanup prompt just right in Claude in Chrome. I keep looking for a shortcut icon to save it, like I thought you were supposed to, but is that still the way?**

The shortcut icon applies only if you still have the classic side panel of Claude in Chrome. There, you click the icon below your prompt to save it as a shortcut. Otherwise, ask Claude to save the prompt as a skill, giving it a name like `drive-organize`. Include your preferred folder names and file categories so that later Google Drive cleanups follow the same system. To reuse it, type "/" and select the skill.